**Can I try an advisor model for one Claude Code run without touching my saved config?**

Yes. Launch Claude Code with the `--advisor` flag:

```bash
claude --advisor opus
```

The advisor is a second, typically stronger model that Claude consults at key moments in a task. For that session, Claude Code uses the flag's model instead of the `advisorModel` setting, and your saved setting stays as it was. You won't find the flag in `claude --help`, because Claude Code doesn't list it there. Note that the advisor is deprecated and turns off in January 2027. Using it after that requires `CLAUDE_CODE_ENABLE_DEPRECATED_ADVISOR` set to `1`, on Claude Code v2.1.353 or later.